**Data conflicts in Claude for Manufacturing**

The Claude for Manufacturing guidance file `absent-is-not-zero.md` treats conflicts in data as findings to report. A duplicate key is never resolved silently: if the same production work order appears twice with different quantities, skills in the Anthropic plugin are told to surface both entries. Two counts that disagree by an order of magnitude are "a finding, not a rounding error," since one of them is measuring something else, and the skill says which was used and why.